**Picking a summarizer without losing kept reasoning**

Thinking that Claude Mythos 5.1 produced in a retained turn survives only while every later compaction request runs on a preserved-thinking model. A single request on a model without preserved thinking breaks that condition. The question arises when a Claude API request names a different supported model to write the summary, which is possible with on-demand compaction under the `compact-2026-09-04` beta. Threshold compaction offers no such choice and summarizes with the request's own model.